Each result of a measured latency search on a Claude API workload comes with its tied set, the list of configurations that tied with it. A configuration here is one choice of model, effort and thinking. The search produces two results, the fastest eligible at no more than today's cost and the fastest eligible within the cost limit. If a latency target was given, the report also states for each result whether the target is met.